**Which name goes after `@` for a claude.ai marketplace**

Installing a Claude Code plugin from a catalog you added from claude.ai calls for the name Claude Code registered locally, which differs from the name shown on claude.ai. If claude.ai lists the marketplace as "Organization library", the install command is `claude plugin install <plugin>@claudeai-organization-library`. Claude Code builds that identifier from the listed name, and local names of this kind begin with `claudeai-`. Adding these marketplaces is possible from v2.1.273, in terminal sessions that sync plugins from your claude.ai account.